**Suppose we find a serious bug in the MCP spec three weeks before release. Can it still be fixed, and who signs off?**

Three weeks out is past the hard freeze, which comes 1 month before a Model Context Protocol (MCP) specification release. From then on the specification changes only for critical fixes.

A fix counts as critical if it addresses either a critical security vulnerability, or a defect in correctness or interoperability that blocks the release. If your bug meets that bar, the fix follows the critical fix procedure, and more than half of the Core Maintainers must approve it in a recorded vote. The procedure and the vote apply to each fix individually.